For a conference demo, Marcus needs Claude Code to start with a special bundle of values that beat whatever his own files and the repository say, and he doesn't want to edit those files.

The Claude Code `--settings` flag fits. It takes JSON, either inline or as a path to a file, so Marcus can keep his demo values in a separate file:

```bash
claude --settings ./demo-settings.json
```

Claude Code applies these values above the user, project, and local settings files. They sit below managed settings, the ones an organization deploys, so the flag ranks under his company's policy. The flag also can't set `Managed` or `Global config` keys, or some user settings keys such as `prependPlugins`. During rehearsal he can run `/status`, where settings passed this way appear on the `Setting sources` line as `Command line arguments`.